**Q: We're about to update Claude Code to 2.1.331 on Google Cloud's Agent Platform. I assume Code Mode won't switch on by itself after the update. Correct?**

Correct. Code Mode, the Claude Code feature in which Claude combines related tool calls into one piece of JavaScript, is experimental and off by default. Anthropic's changelog entry of November 23, 2026 says it "stays off until you turn it on." Updating to version 2.1.331 or later is one step toward using it, but the update alone does not enable it. To try it in a terminal session, check the requirements and then launch Claude Code with the feature on:

```
CLAUDE_CODE_EXPERIMENTAL_CODE_MODE=1 claude
```